`read:compliance_org_data` is the scope to move to when a Claude Compliance API integration still depends on the retired `read:compliance_org_settings`. A Compliance Access Key's scopes cannot be edited, so the move follows this order:

1. Create a new Compliance Access Key with `read:compliance_org_data` selected.
2. Update the integration to use the new key.
3. Delete the old key.

The retirement does not affect a key that already carries `read:compliance_org_data`.